Self-hosted Claude Code runners join a pool by presenting a registration key. When such a key is minted, the Compliance API activity feed logs the event without ever storing the key. What the entry does contain is a `jti`, the `runner_pool_id`, and optionally an `expires_at` value and a `label`. Look for the activity type `claude_code_runner_pool_secret_minted` in the results of `GET /v1/compliance/activities`.